Someone who wants Claude available in their browser, working next to whatever web page they are viewing, is describing the Anthropic product called Claude in Chrome. "Bring Claude into your browser to work alongside any page" is how Anthropic's Help Center summarizes it. When the need is help from Claude in the browser itself, beside the page in use, Claude in Chrome is the name to look for. Help articles for it cover getting started, permissions, safe use, admin controls and troubleshooting.